Claude skills, which are folders of instructions, scripts, and resources that Claude loads when a task needs them, suit work that a team repeats to its own standard. Typical examples include a first-pass contract reviewer that a legal team runs against its own playbook, a summary formatter that writes in the organization's voice, and an incident postmortem produced in the organization's template.